XVCL is a VCL transpiler, meaning that it converts XVCL files into VCL, the code written in Fastly development. It has metaprogramming features such as loops, constants and macros. One of the six skills in the Fastly Agent Toolkit, the plugin that Fastly lists in the Claude plugin marketplace, covers XVCL for coding agents.